**Acceptance tests for a Linked billing back end**

Run these checks before you publish an OAuth app that uses Linked billing, the Claude API beta that charges requests to a customer's Claude organization. Use a test customer, a second organization of your own. A connection is the link between that organization and one of your user profiles.

**Test 1: the linking flow stops early on failure.** Make the pushed authorization request, the step that comes before the browser goes to the approval page, fail. Pass condition: your product does not redirect the browser.

**Test 2: the payer is written down.** Send a request whose `billing_policy` has `bill_to: "user_profile"`, with the beta header `user-profiles-billing-2026-10-01`. Pass condition: your own logs contain an entry for it. The response can't serve as evidence, because a successful billed request looks like any other and no response names the payer.

**Test 3: self-paid traffic keeps the person's profile.** If your product has a profile for each person, send a request that you pay for, with `billing_policy` left out or `bill_to` set to `"self"`. Pass condition: the code accepts the person's own profile ID here and switches to the customer's profile ID for requests that the customer pays for. If Anthropic has limited your organization to billing customers, expect `linked_billing_required` on self-paid requests instead.

**Test 4: a scope change overwrites stored credentials.** Link with `billing:attribution`, then approve again with `offline_access` added. The code exchange ends the first connection along with its OAuth tokens and creates another under a different ID. Pass condition: your database holds the new connection ID and the new OAuth tokens. Saving only the tokens fails the test.